A theatre's ticketing team is trying its seat-finder agent on both the hosted Claude Managed Agents service and a self-hosted server, and session IDs from both land in one spreadsheet. A developer has been typing each row's origin into an extra column by hand.

With default settings, the ID already shows it. A self-hosted Claude Managed Agents server has a setting, `server.id_marker` (`CMA_SERVER__ID_MARKER`), that controls what follows the prefix in each ID the server creates. Its default, `local`, produces session IDs like `sesn_local_01…`, while the hosted service's look like `sesn_01…`. A row starting with `sesn_local_01…` therefore came from the self-hosted server.

The shortcut stops working if someone changes the settings file to this:

```yaml
server:
  id_marker: none
```

With `none`, the self-hosted server creates IDs such as `sesn_01…`, in the same form as the hosted service.